**Copying response fields into a `MessageParam` by hand: is there a shortcut?**

*For my multi-step tool loop on the Claude API, I rebuild each assistant turn field by field, because the Go SDK's response type differs from the request type. It's tedious. Am I missing a helper?*

You are. The Anthropic Go SDK returns a `Message` from `client.Messages.New`, while the conversation history is a slice of `MessageParam`. One call, `resp.ToParam()`, converts the first into the second:

```go
messages = append(messages, resp.ToParam())
```

Here `resp` is the response and `messages` is your `[]anthropic.MessageParam`. In a manual tool use loop, append the assistant turn this way before you process any tool calls, and add the user turn that holds the tool results after it.